How does work get retried after a self-hosted worker fails it? In Claude Managed Agents (beta), a failure on the claimed work item, such as an error mounting a memory store, leaves the session `idle`. The work has to be re-queued so that the next claim by a worker attempts it again, and the event that does this is `user.interrupt`. The choice may look odd, because an interrupt is a no-op against threads idle with `end_turn` or `budget_reached`, but this self-hosted failure case is an exception.